**Worked example: a monthly email channel report**

Suppose a marketer asks for last month's email results using the performance-report skill from the Marketing plugin in Anthropic's knowledge-work-plugins GitHub repository. The figures below are made up for illustration.

For email, the skill lists emails sent, delivered and bounced, open rate, click-through rate, unsubscribe rate and conversion rate. A social channel report would instead use impressions and reach, engagement rate (likes, comments, shares), follower growth, click-through rate and top-performing posts. The metrics go into the Key Metrics Dashboard, a six-column table:

| Metric | This Period | Prior Period | Change | Target | Status |
|---|---|---|---|---|---|
| Open rate | 26% | 24% | +2 points | 25% | On track |
| Click-through rate | 1% | 3% | -2 points | 4% | Off track |

On track means meeting or exceeding the target, and Off track means significantly below it. The middle status, At risk, is for a metric below target but within an acceptable range.

Later, What Worked presents the top 3-5 wins with specific data, a hypothesis for each result and a way to replicate or scale it. What Needs Improvement presents the bottom 3-5 performers with specific data, hypotheses for the underperformance and recommended fixes. The fall in click-through rate could appear there.

A recommendation must say what to do, why (tied to a specific insight from the data), the expected impact and the effort (each high, medium or low), and a priority of immediate, next sprint or next quarter. One might read: rewrite the link text; because opens rose while clicks fell; impact high; effort low; priority immediate.

In the skill's 2x2 matrix, that high-impact, low-effort item is labeled "Do first". High impact with high effort is "Plan for next sprint", low impact with low effort is "Do if time allows", and low impact with high effort is "Deprioritize".